**Q: We're reorganizing Slack. Which changes wipe Claude Tag transcripts from the Compliance API?**

**A:** Claude Tag session transcripts have no default retention period. They are deleted when any of these happens:

* The channel is removed from Claude Tag, apart from what a channel removal leaves.
* The channel is deleted in Slack.
* The Slack workspace or Enterprise Grid is disconnected.
* The Slack app is uninstalled from a workspace.

One similar-looking action is different: removing the organization-wide installation from an Enterprise Grid does not delete the transcripts.

Before you remove a channel or disconnect a workspace, export any transcript you must keep from the remote session endpoints. Those endpoints don't return a deleted session, and its transcript can't be recovered through the Compliance API.